A release manager named Tomás has Claude list open pull requests each morning. An automated step on his machine appends his GitHub token to the command before it executes, and he wants that routine to keep running unattended.

That step is a Claude Code hook. From February 16, 2027, in auto mode with server-side classifier review, where the server checks actions in his place, an action may not run when a hook adds a secret in a flag, header, or URL. For a Bash command that doesn't read any variables, Tomás can have the hook put the secret in a variable at the start of the command:

```bash
GH_TOKEN=<token> gh pr list
```

For other actions, or if the command still doesn't run, he needs another permission mode. In the CLI, `Shift+Tab` switches modes.